**Attaching and removing a session resource**

Attaching a resource to a Claude Managed Agents (beta) session breaks the usual naming habit of the SDKs. Developers used to `create` in Python and TypeScript, or `New` in Go, need a different verb here. Removal differs from the session itself too: a session resource can be deleted but not archived. Retrieval, update and listing keep their usual names. The attaching call is `sessions.resources.add`, or `Sessions.Resources.Add` in Go.

```
client.beta.sessions.resources.add       # Go: client.Beta.Sessions.Resources.Add
client.beta.sessions.resources.delete    # Go: client.Beta.Sessions.Resources.Delete
```